**Q: Which skills in Anthropic's small-business plugin do the personal-data rules apply to? Is it a fixed list?**

There is a list of skills the rules govern first, but the rules reach the whole plugin. The shared file `small-business/shared/personal-data.md` in anthropics/knowledge-work-plugins names seven: `payroll-prep`, `plan-payroll`, `hiring-screener`, `tax-season-organizer`, `ap-processor`, `ticket-deflector` and `month-end-prep`. Every other skill applies the rules the moment a connector, meaning a link to an outside tool such as a payroll or support system, returns one of the personal fields the file lists. Those fields include Social Security numbers, dates of birth, home addresses of employees and contractors, full card or bank account numbers, per-person pay and customer contact details.